**Q: How can I tell whether a hill-climbing round measured my prompt change or just a bad hour of infrastructure?**

Look at `errors.jsonl`. In eval hill-climbing, where you repeatedly change a Claude-powered app and rerun a fixed eval, that file holds each round's infrastructure health: retries, timeouts and served-model mismatches. Put the round's error profile next to the baseline's, the baseline being the run from before you changed anything. If the two differ grossly, the round is void. Its score is not a comparable data point, so don't rank it against other rounds or use it to keep or revert the change. Run the round again and compare the rerun instead.